**Running a command yourself inside a Claude Code session**

Sometimes you know exactly which command you want and would like Claude to see the result, without Claude interpreting or approving it first. Claude Code lets you do this from the prompt: the command streams its progress live, the command and output join the conversation context, and `Ctrl+B` backgrounds it if it runs long. Put `!` in front of the command:

```bash
! ls -la
```

This is called shell mode. Even with sandboxing turned on, such commands execute outside the sandbox in most sessions.